Why would the Claude API answer 401 when your token is known to be good? Check whether an API key is set in the same environment. With both variables present the key wins, so a stale value in `ANTHROPIC_API_KEY` fails the call regardless of the valid `ANTHROPIC_AUTH_TOKEN`. Some older SDK major versions behave differently and send both headers. Keep only the credential that you intend. If that is a current API key, drop the token:

```bash
unset ANTHROPIC_AUTH_TOKEN
```